Shipping alerts in the Claude Agent SDK email agent demo are produced without any model call. Checks with `includes` on the sender and subject, plus a few regular expressions on the body, do all the work, which shows that a listener script can skip `context.callAgent` entirely. The TypeScript example fires on `event: "email_received"` and carries `id: "package_tracking"`. Its name is Package Tracking Watcher, and its file is `agent/custom_scripts/listeners/package-tracking.ts`.